Delegation in Claude Code and the Claude Agent SDK can be automatic or explicit. Anthropic says Claude picks a suitable helper for a task by going on that helper's description, and a user may instead ask for a particular helper. Each has a user-defined configuration covering its job, its approach to problems and the tools open to it. These configured assistants are subagents, as explained in Anthropic's guide "Skills explained," dated March 5, 2026.